**Why `content[0].text` stops working after leaving Claude Opus 5**

Code that ran Claude Opus 5 with thinking off could read the reply by position:

```python
reply = content[0].text
```

That Python line is unreliable on Claude Fable 5.2, where adaptive thinking is always on and `thinking` blocks precede the text. Select blocks by their `type` instead. The same workloads need another look at `max_tokens`, because thinking counts against it along with the response. To keep token use down, lower the effort level. The setting that switched thinking off, `thinking: {type: "disabled"}`, has to be deleted, as Claude Fable 5.2 returns a 400 error for it.